**Messages API: model reach and eligibility status**

The Claude Messages API, served at `/v1/messages`, handles standard calls that generate Claude responses, and it runs on every Claude model. It holds two data handling statuses. For HIPAA readiness, it is eligible. For zero data retention, it is also eligible, with one exception: restrictions apply to the group of models that Anthropic calls Covered Models. The API's status is stable on the Claude API, Amazon Bedrock, Amazon Bedrock (bedrock-runtime), Claude Platform on AWS, Claude Models on Google Cloud (both Anthropic managed and Google managed), and Microsoft Foundry.